**How long to pause after hitting a plugin rate limit**

A client that exceeds a rate limit in the Plugins API for Claude Enterprise is told how many seconds to hold off. The figure arrives with the `429` status in the `retry-after` header. To see which limit a response reflects, keep in mind that a marketplace validation reports its own 10-per-minute limit, while a refused request reports the limit responsible for the refusal. That information is carried in the `anthropic-ratelimit-requests-*` headers.